**Q: Sales just signed a company that expects to qualify for EFS next quarter. Our Claude offering is promptable. Can we turn EFS on for them now and let eligibility catch up?**

No. With a promptable offering, Enterprise Frontier Safeguards (EFS) is available only to eligible end customers, meaning those of your own customers who meet the eligibility criteria. The timing is part of the requirement: an end customer has to be eligible when you first serve them. An expectation of qualifying later doesn't satisfy that.

You aren't forced to turn the company away, though. A promptable offering's other end customers can still be served with standard data retention and human review.